On a Saturday, the on-call engineer for a city transit app hears that the app keeps closing and that some riders get no alerts. He needs to see what the server code recorded, check the crash reports, send himself a trial alert, and perhaps review a rider's account and the app's remotely set options.

The app runs on Google Firebase, and the Firebase plugin for Claude Code lists a key capability for each step. Cloud Functions log retrieval shows the server code's logs. Crashlytics issue tracking covers the crashes. Cloud Messaging sends notifications. User authentication management handles the account, and Remote Config template management handles the configuration templates. With the plugin installed, he can write prompts taken from its marketplace listing: "Show me the latest Cloud Functions logs", "Get the Crashlytics issues from the last 24 hours" and "Send a test notification via Cloud Messaging".